**A teammate and I computed the cost of the same Claude eval run and our totals are several times apart. Who's wrong?**

Possibly neither of you. You may be using different pricing bases, and one run's reported cost can diverge severalfold across them. The usual culprit is prompt caching: a cache-adjusted accounting prices cached input at the cache-read rate, while a flat accounting does not, and the two separate quickly when the cache rate is high. In a cost-reduction search, lock the basis up front and state it explicitly. Settle three things: which price sheet applies, whether the figures are cache-adjusted, and whether you use promotional or standard pricing. Every cost comparison in the search should then be measured on that stated basis.